**Workarounds for the sample `calculator` tool**

Because the `calculator` tool in the Claude Cookbook "Tool evaluation" notebook (Python, September 10, 2025, model set to `claude-sonnet-4-6`) lacked common functions, the agent found other routes. It split calculations into basic arithmetic, rounded results manually and took square roots with `**0.5`:

```
(57.95918367346939)**0.5
```

That expression returned 7.61309291112813, which the agent rounded to 7.61. With no logarithm available for the pH task, it relied on the known approximation log10(3.5) ≈ 0.544, obtained 4.456 and answered 4.46.